Acceptance of `metadata.user_id` is a condition that your own proxy or gateway must meet when it sits between a self-hosted Claude Managed Agents server and the service answering its model calls. The server writes this field into the request body on calls to the Claude API, to Microsoft Foundry, and to a model gateway that accepts the same requests as the Claude API. On any of those three paths, an intermediary of yours that rejects the field makes every model call fail.